**Q: Expenses came in over budget and leadership wants to know why, in words and not just a number. Can the Finance plugin for Claude help with that?**

Yes, through its `variance-analysis` skill. A variance is the gap between two figures, such as budget and actual. In the Finance plugin for Claude, this skill decomposes financial variances into drivers and supplies narrative explanations along with waterfall analysis. It is used for budget vs. actual, period-over-period changes, and revenue or expense variances, so an expense overrun against budget is one of its stated uses. Qualified financial professionals should review the output before it is used in reporting or filings.